**Q: My low-effort arm shows odd cost spikes. I reuse one Claude session and alternate the top-level effort each turn so both arms hit the same cache. What's going on?**

The alternation is the likely culprit. On the Claude Messages API, the top-level effort setting shapes the rendered prompt, and changing it mid-conversation can invalidate all or part of the prompt cache. That invalidation noise then lands in your effort arm's cost numbers and looks like an effect of effort.

The shared cache you were aiming for can't be counted on either: the cache is per-model, and different top-level effort settings may not share it. Give each model × effort combination its own session and hold effort fixed for the whole session whose cost you measure.